A response that consumes its entire output allowance becomes more likely once effort reaches `high` or goes above it to `xhigh` or `max`. Those levels make Claude think more readily and more deeply under adaptive thinking, the mode where it sizes its own reasoning per request. The Claude Messages API parameter that needs spare room in this case is `max_tokens`, shown here in a Python SDK call:

```python
client = anthropic.Anthropic()

response = client.messages.create(
    model="claude-opus-5-6",
    max_tokens=16000,
    thinking={"type": "adaptive"},
    messages=[{"role": "user", "content": "Compare these two pricing options."}],
)
```